# Worked example: JSON output from Claude Opus 5.6 with `response_format`

A developer testing `claude-opus-5-6` through Anthropic's OpenAI SDK compatibility layer wants product records back as JSON. That layer lets an official OpenAI SDK call the Claude API using Chat Completions.

**Attempt 1.** The request sets `response_format` to `json_object` and gets a 400 error. The layer takes one form only, `json_schema` with `strict: true`. A value of `text` would have failed in the same way.

**Attempt 2.** The developer supplies a schema, but it includes a custom `x-order` keyword and marks a nested object as `nullable`. Another 400 follows. Keywords that aren't part of JSON Schema are refused except on Claude 5.5 and earlier models, so `x-order` has to go. Although `nullable` gets special treatment, that covers strings, numbers, booleans, arrays and enums. It is rejected on an object, beside `anyOf`, `allOf` or `$ref`, and within `allOf`. The developer keeps it on a string field and drops it from the object.

**Attempt 3.** The call succeeds but ends with `finish_reason: "length"`. The JSON may be incomplete or missing, so the developer throws it away and resends with a larger `max_completion_tokens` (a larger `max_tokens` is the alternative).

**Attempt 4.** The result is `"length"` again, which is the signal to stop retrying. On models later than Claude 5.5, including Claude Opus 5.6, this value can also mean that the response doesn't match the schema. The next step is to compare the prompt with the schema and confirm that both ask for the same keys and values.